A comment in a drone-inspection service's Go code read: "hand-rolled HTTP client, because the official library is alpha." A new hire found it in June 2025 and asked whether the reason still held.

It had expired in two steps. Anthropic's official Go SDK, hosted at `github.com/anthropics/anthropic-sdk-go`, moved from alpha to beta on March 31, 2025. It then moved from beta to its first stable release on May 22, 2025, the same day that Claude Opus 4 and Claude Sonnet 4 launched.

| Date | Go SDK change |
|---|---|
| March 31, 2025 | Alpha to beta |
| May 22, 2025 | Beta to first stable release |

The comment had been accurate only before March 31, 2025. By June, the team could replace its home-made client for the Claude API with a Go SDK that had reached a stable release.